**Questions and answers: is the Code with Claude session on model choice the one you need?**

*A new model release has shipped, and I have to decide whether to use it. Which session addresses that?*

The Code with Claude London session titled "Picking the right model" is aimed at this situation. According to its description on claude.com, its purpose is to let you "make a confident call each time a new release ships."

*What does the session cover?*

It covers techniques for testing models and for comparing one model with another. The description calls these techniques "hands-on."

*What are the models tested against?*

They are tested against your use case, meaning the specific job that you want a model to do. Both the testing and the comparison take that job as their reference point.

*Does it help with a single decision or with repeated ones?*

The wording "each time a new release ships" points to repeated ones. The choice of model comes up again with every release, and the techniques are presented as a way to make that choice confidently on each occasion.

*Can I watch "Picking the right model" online?*

Yes, claude.com offers a recording of the London session. The "Watch recording" option appears on the session's page, https://claude.com/code-with-claude/session/ldn-picking-the-right-model.